**Q: What goes into the bull, base and bear write-up for an initiation report under the initiating-coverage skill?**

A: Scenario analysis must run 1,500-2,000 words, according to the quality checklist of the initiating-coverage skill in the equity-research plugin of anthropics/financial-services. The three cases each have a distinct requirement. The bull (upside) case needs specific parameters and catalysts. The base case needs a detailed rationale. The bear (downside) case needs specific triggers. On top of those descriptions, the checklist asks for a probability assessment for each scenario, so all three cases are given a likelihood.